**Letter to a new Claude Console administrator**

Hello Noor,

You take over access requests on Monday, so here is how I think about them.

Everyone in our Claude Console organization can use the Playground, and the `user` role gives that and nothing more. Three roles each put one thing on top: `claude_code_user` adds Claude Code, `developer` adds managing API keys, and `billing` adds managing billing. Yours is `admin`, which holds all of those permissions and also manages users. When a request arrives, I find the single permission the person needs and pick the role that carries it.

Workspaces have a second list of roles, and the prefix tells you which list you are reading. There are four: `workspace_user`, `workspace_developer`, `workspace_admin` and `workspace_billing`. None of them is named after Claude Code.

One request will surprise you. The team that registers our end customers as user profiles will ask for a credential, and because the work sounds administrative you may want to hand over an Admin API key. That is the wrong key. User profiles are a separate API from the Admin API, and on the Claude API `/v1/user_profiles` takes a Developer API key or a token with the `workspace:developer` scope. Check who stands behind the credential as well: the person or service account needs the developer role or higher. Note the colon in that scope name, since `workspace:developer` is a token scope and `workspace_developer` is a workspace role.

Good luck,
Teo